**`CLAUDE_AUTO_BACKGROUND_TASKS`**

`CLAUDE_AUTO_BACKGROUND_TASKS`, when set to `1`, force-enables automatic backgrounding of long-running agent tasks in Claude Code. A subagent then moves to the background once it has run for approximately two minutes. There is one exception: if Claude has queued a tool call, such as a file edit, behind the subagent, the subagent completes in the foreground before that call begins. On Claude Code v2.1.212 or later, the variable also enables automatic backgrounding of long MCP tool calls in non-interactive mode.

```bash
export CLAUDE_AUTO_BACKGROUND_TASKS="1"
claude
```